# How to rotate an Admin API key for a Claude Console or Claude Enterprise organization

An Admin API key is the credential that a program uses to manage and report on an Anthropic organization, for example through the Admin API. It comes in two kinds: a Console Admin API key for organizations managed in the Claude Console (`platform.claude.com`), and an Enterprise Admin API key for organizations managed in Claude Enterprise (`claude.ai`). The replacement procedure has the same three steps for either kind.

**1. Create the new key.** Use the ordinary key-creation steps for your type of organization, Claude Console or Claude Enterprise. Leave the old key in place for now.

**2. Move your program onto the new key.** Update the credential that the program sends, then confirm that its calls succeed. A key goes in the `Authorization` header as `Bearer <credential>`, and it also works in the `x-api-key` header.

**3. Delete the old key.** The page to visit depends on which kind of key you are retiring:

| Kind of key | Where to delete it | URL |
| --- | --- | --- |
| Console Admin API key | **Admin keys** page in the Claude Console | https://platform.claude.com/keys/admin-keys |
| Enterprise Admin API key | **API settings** page in claude.ai (**API** under **Organization settings**) | https://claude.ai/admin-settings/api-access |

The order matters in practice. Because the check in step 2 comes before the deletion in step 3, the old key still exists if the new one turns out to be set up incorrectly.